**Starting Claude Managed Agents onboarding from a template?**

*I know there are quickstart templates. I thought you only got to them by going through the interview and hoping one gets suggested. Any shortcut?*

You can name one directly. The onboarding command accepts a quickstart template name after the subcommand:

```
/claude-api managed-agents-onboard deep-researcher
```

That invocation onboards from the Claude Managed Agents quickstart called `deep-researcher`, and another quickstart's name goes in the same position. The route you had in mind also exists: when you run `/claude-api managed-agents-onboard` with no argument and describe the job, the interview offers a template once if one fits. Passing the name is the direct choice when you already know which template you want.